**Do I have to use the `TryPick` methods on citations?**

*Pattern matching is the house style in our codebase. Can Claude citations be handled that way in C#?*

They can. The Claude API's C# SDK models each citation as a `TextCitation`, a union that wraps one of several location types, and it gives you two ways in. The first is to match on `.Value`, here with `text` as a `TextBlock` from the response:

```csharp
foreach (var citation in text.Citations ?? [])
{
    switch (citation.Value)
    {
        case CitationCharLocation c:
            Console.WriteLine($"chars {c.StartCharIndex}-{c.EndCharIndex}");
            break;
        case CitationPageLocation p:
            Console.WriteLine($"pages {p.StartPageNumber}-{p.EndPageNumber}");
            break;
    }
}
```

The second is to call an accessor on the citation: `TryPickCitationCharLocation`, `TryPickCitationPageLocation`, `TryPickCitationContentBlockLocation`, `TryPickCitationsSearchResultLocation` or `TryPickCitationsWebSearchResultLocation`. Only the final two spell `Citations` in the plural.